Must every integration with Claude carry a secret key? No. Some of the ways to authenticate on Claude Platform work without one, so you might be able to skip key creation entirely. Review the options under "Choose your path" on the Authentication documentation page before you start. If a key-based method is the one you settle on for calling the Claude API, the credential to create is a Developer API key.